# Worked Example: An SDK Application on Microsoft Foundry Moves to Claude Code 2.1.332

Suppose a team runs Claude Code on Microsoft Foundry, drives some sessions through the SDK, and collects OpenTelemetry events. Upgrading to 2.1.332 raised three questions for a setup like this.

**Step 1: Is the default model deployed?** The release made Sonnet 5.5 the default on Foundry. It also pointed Foundry's `sonnet` alias at Sonnet 5.5 and its `opus` alias at Opus 5.5. The team has two options: deploy `claude-sonnet-5-5`, or set `ANTHROPIC_DEFAULT_SONNET_MODEL` to a model it has already deployed. A colleague using Google Cloud's Agent Platform would see `sonnet` move to Sonnet 5.5 too, while one on Amazon Bedrock would still get Sonnet 4.5 from that alias in this release.

**Step 2: Does the application relay text mid-turn?** From Opus 4.8 on, mid-turn messages from the SDK and from `claude -p` count as the user's wherever feature flags aren't fetched. Clouds and sessions with telemetry off are the stated examples of that condition. If the application forwards text from somewhere other than the user, it marks that text this way:

```
isSynthetic: true
```

**Step 3: Should sent messages appear in telemetry?** Version 2.1.332 added an OpenTelemetry event named `assistant_response`. It covers text that Claude sends through SendUserMessage or through Cowork's message tool, and it is emitted only when response logging is on:

```
OTEL_LOG_ASSISTANT_RESPONSES=1
```

With response logging left off, the team receives no such event for that text.